The clinical-trial-protocol skill, a Claude Code skill in Anthropic's anthropics/healthcare GitHub repository, includes a drug/biologics regulatory research workflow as Step 2.2 of its research step. It runs only when the intervention type is "drug" or "biologics". The workflow opens by having Claude query two FDA resources, Drugs@FDA and the Orange Book, to classify the product. Claude determines whether it is a new chemical entity or a previously approved moiety, whether it is OTC or Rx (21 CFR 330-358), whether it is a controlled substance (21 CFR 1308, Schedule I-V), and whether it is a small molecule, biologic or biosimilar.